Inside an `anthropic_beta_agent` resource, the Anthropic Terraform provider (beta) takes `model`, `system` and `tools` to define a Claude Managed Agents agent. The built-in toolset is the `tools` entry keyed `agent_toolset_20260401`, and its `configs` list turns single tools off.

```hcl
resource "anthropic_beta_agent" "assistant" {
  name = "quickstart-assistant"

  model = {
    id = "claude-opus-5-6"
  }

  system = "You are a concise, careful assistant."

  tools = [
    {
      agent_toolset_20260401 = {
        configs = [
          { web_search = { enabled = false } },
          { web_fetch = { enabled = false } },
        ]
      }
    },
  ]
}
```

This agent uses `claude-opus-5-6` with web search and web fetch disabled.